A marketing operations lead at a software company heard that a Cowork plugin could help Claude write in her company's style, and before trying it she wanted to know who built it and where its files are kept. The plugin is Brand Voice, made by Tribe AI (tribe.ai) for Claude Cowork. Its README says it was built as a Cowork launch partner, so the authorship belongs to Tribe AI. The files sit in Anthropic's public GitHub repository anthropics/knowledge-work-plugins, inside the folder `partner-built/brand-voice`. To read about it, she opens that repository, goes to `partner-built/brand-voice`, and starts with `README.md`, which describes the features, connectors and setup steps.